**Watermark coverage across Claude models and platforms**

*Q: A teammate told me every word any Claude model produces, on any platform, gets marked as machine-generated. Can I plan around that?*

Your teammate is overstating it. Anthropic does apply a text watermark, and text generated by supported Claude models carries it. Coverage extends only to supported models and platforms, so you can't assume it for every model or every place Claude runs. Anthropic keeps the list in its support article "How Claude marks AI-generated content" (https://support.claude.com/en/articles/16266773-how-claude-marks-ai-generated-content). Look up your exact model and platform there before you plan around the mark. For background on the watermark itself, read "How Claude's text watermark works" at https://www.anthropic.com/news/claude-text-watermark.